Did you change how much memory the server gets after upgrading self-hosted Claude Managed Agents? If you roll back without carrying the present limit over, any session too big for the old release's limits is ended for good when its next turn comes. Docker Compose operators put the current limit on the server's service in the old `docker-compose.yml`. Kubernetes operators put it in `server.resources.limits.memory`.